The owner of an online shoe shop spends her evenings clearing a queue of shopper messages and wonders how many of them software could settle without her. Tidio, a customer service platform focused on e-commerce, offers an AI agent called Lyro for this work. Lyro is powered by Claude, Anthropic's AI model, and handles customer interactions across channels including live chat and email. According to Anthropic's customer story about Tidio, e-commerce businesses using Lyro can resolve up to 90% of customer inquiries automatically. That 90% is an upper figure rather than a typical result; Tidio reported 71% automation for its own support. For the shop owner, the story's claim means that up to nine in ten incoming questions could be resolved by Lyro without a person replying.